**Which permissions does my key need to read and delete chats?**

*New to the Compliance API for Claude Enterprise. What do I ask for when we create the key?*

Ask for a Compliance Access Key, which is created in claude.ai and begins with `sk-ant-api01-...`. It is the only kind of key that can carry the two scopes (named permissions) involved:

- `read:compliance_user_data` is required for retrieving chats, files, and projects.
- `delete:compliance_user_data` is needed in addition when you call the delete endpoints.

If your job only exports content, the read scope is enough, since nothing except the delete endpoints requires the delete scope. A tool that also removes chats, files, or projects needs both scopes on its key.